**Looking up Claude usage by place**

Questions about how Claude is used in different places map to tools for countries, for subregions, and for comparing regions. A side-by-side regional comparison calls for `econ_index_compare_regions`. At the subregion level the tools are `econ_index_list_subregions` and `econ_index_get_usage_by_subregion`, while `econ_index_list_countries` and `econ_index_get_usage_by_country` cover countries. All five belong to the read-only Anthropic Economic Index plugin, which queries the public dataset of that name.